**Code review: a self-hosted Managed Agents deployment on Claude Platform on AWS**

The pull request moves an agent to Claude Platform on AWS, which Anthropic operates over AWS infrastructure. Its plan is to run sessions on a self-hosted environment, attach a memory store, and reuse a Console-generated environment key for the workers. It includes this Python smoke test:

```python
from anthropic import AnthropicAWS

client = AnthropicAWS()
client.messages.create(
    model="anthropic.claude-opus-5-6",
    max_tokens=1024,
    messages=[{"role": "user", "content": "Hello"}],
)
```

**Model ID.** Change it to `claude-opus-5-6`. The `anthropic.` prefix is an Amazon Bedrock convention, and this platform uses bare first-party IDs.

**Memory store.** Session creation will reject this combination, since self-hosted environments on Claude Platform on AWS cannot have memory stores attached. Either remove the store or move the sessions to a cloud environment, where attaching one works as usual.

**Worker key.** A Console-generated environment key does not work against the AWS endpoint. If the workers stay self-hosted, have them use IAM/SigV4 or an AWS-Console API key, plus the `AnthropicSelfHostedEnvironmentAccess` managed policy.

**The 403 in the test log.** The author proposes adding `ANTHROPIC_AWS_WORKSPACE_ID` on the theory that it is unset. A 403 shows that the server received the request, and an unset workspace ID would have thrown at `AnthropicAWS()` instead. Please check whether the configured `workspace_id` is incorrect, and whether the calling principal is missing an IAM action.